**The text-or-image union in the Claude Messages API**

Where the Claude Messages API permits exactly two kinds of block parameter, a text block (`TextBlockParam`) or an image block (`ImageBlockParam`), the type in question is `ContentBlockSourceContent`. It is narrower than `ContentBlockParam`, the broader union that also lists `DocumentBlockParam` and 13 more variants alongside those two.